**Practicing under questioning**

A law student who expects to be cold-called on a case can have the professor's likely questions predicted and then drilled, using Anthropic's claude-for-legal Law Student Plugin. That job belongs to `/law-student:cold-call-prep [case]`. For practice on a whole subject, the plugin has a different routine in which it poses a question, hears the student's response and challenges it, all while withholding the answer. That routine is invoked with:

```
/law-student:socratic-drill [subject]
```